Forty-five seconds past expiry is too late for a JWT sent to Anthropic's Workload Identity Federation exchange, while ten seconds past is still inside the allowance. The limit is 30 seconds of clock skew, and a token older than that draws `401 authentication_error`. Verify that your identity provider keeps projecting fresh tokens and that the Anthropic SDK rereads the token file. The claim being tested is `exp`.